A question from Claude that goes unanswered for a while doesn't strand a Claude Code cloud session. While the session sits idle, you can reply later, provided environment expiry hasn't been reached, and work resumes from that reply. You can look in on the task or talk to Claude directly from claude.ai or the Claude mobile app, and this holds for a session launched from the terminal with `claude --cloud`.